# Golden Hour: A Theme in Anthropic's theme-factory Skill

Anthropic's GitHub repository anthropics/skills holds the company's implementation of skills for Claude. A skill is a folder of instructions, scripts and resources that Claude loads dynamically to improve its performance on specialized tasks. One of these folders is theme-factory, and among its files is `skills/theme-factory/themes/golden-hour.md`, which defines a theme named Golden Hour.

The file opens with a one-sentence description of the theme: "A rich and warm autumnal palette that creates an inviting and sophisticated atmosphere." That sentence names a season, autumn, and states the mood that the colors are meant to produce, which is both inviting and sophisticated.

Four colors make up the palette, and each has a name and a hexadecimal color code. They appear in this order: Mustard Yellow is `#f4a900`, Terracotta is `#c1666b`, Warm Beige is `#d4b896`, and Chocolate Brown is `#4a403a`.

Golden Hour specifies type as well as color. Its typography entry has two lines:

```markdown
- **Headers**: FreeSans Bold
- **Body Text**: FreeSans
```

Both lines name FreeSans, so headings and running text share a typeface. What separates them is the bold form, which is assigned to headers, while body text is set in plain FreeSans. A document that follows the theme therefore draws on four hex values and two font settings.